# Questions and Answers: Options on the Create Agent Endpoint

The questions below concern Create Agent, the beta Claude API endpoint (`POST /v1/agents`) for defining an agent in Claude Managed Agents.

**Which model strings can go in `model`?**
The listed strings that are not deprecated are `claude-opus-5-6`, `claude-sonnet-5-6`, `claude-fable-5-2`, `claude-haiku-5-5`, `claude-sonnet-5-5`, `claude-opus-5-5`, `claude-fable-5-1`, `claude-sonnet-5`, `claude-fable-5`, `claude-opus-5`, `claude-opus-4-8`, `claude-opus-4-7`, `claude-opus-4-6`, `claude-sonnet-4-6`, `claude-haiku-4-5` and `claude-haiku-4-5-20251001`.

**How many effort levels exist?**
There are five values for `effort`, the model config field that sets how hard Claude works per inference call:

- `low` puts latency ahead of reasoning depth.
- `medium` weighs latency and reasoning depth against each other.
- `high` leans toward reasoning depth.
- `xhigh` is extra-high effort.
- `max` puts reasoning depth ahead of latency.

**Does every model take every level?**
No. Not all models accept `xhigh`.

**Must a request say which identity the agent runs as?**
It does not have to. The `execution_identity` parameter, which sets the execution principal for runs of the agent, is optional. Leaving it out stores the default, the Anthropic-managed service account.

**Is there a difference between omitting `execution_identity` and sending the service account explicitly?**
The stored result is the same. Each of these bodies stores the default principal:

```json
{"name": "Indexer", "model": "claude-haiku-5-5"}
```

```json
{"name": "Indexer", "model": "claude-haiku-5-5", "execution_identity": null}
```

```json
{"name": "Indexer", "model": "claude-haiku-5-5", "execution_identity": {"type": "service_account"}}
```